**`thread_unsupported_request`: drop the feature or drop the thread**

`thread_unsupported_request` is returned with status 400 when a Claude Messages API request combines the `thread` field with something message threads can't handle. Message threads are in beta under the `message-threads-2026-08-12` header. Look at `error.details.unsupported`, which names the offending feature when it is present; it may be absent. Two ways forward exist: take that feature out and keep the thread, or keep the feature and send the request without `thread`.